**Q: I write code for a living and keep hearing about Anthropic's "engineering" plugin. What is it, and do I need Cowork to use it?**

The engineering plugin is a software engineering plugin in Anthropic's GitHub repository anthropics/knowledge-work-plugins. Its primary target is Cowork, Anthropic's agentic desktop application, but Cowork is not a requirement: the plugin also works in Claude Code. It covers six areas of everyday engineering work, which are standups, code review, architecture decisions, incident response, debugging and technical documentation. A developer who already uses Claude Code can run it there without switching to the desktop application.